Customers on Amazon Bedrock turn to AWS when they want access to Anthropic's Zero Data Retention offering with customer-owned storage. Those on Claude Models on Google Cloud (Google managed) have a different contact, their Anthropic account team. In both cases the offering being requested is Enterprise Frontier Safeguards (EFS), which is in beta and intended for eligible organizations.